Generating `state`, `nonce`, and the code verifier on the device, storing them there, and launching a browser at the authorization URL is how a desktop, CLI, or mobile app begins. The callback returns to that same app, which verifies `state` and `iss` locally. What remains is the code exchange, ID token validation, and account creation or linking, numbered Steps 3 to 5 in the Sign in with Claude beta. Those also happen in the app when it is a public client, the type that has no client assertion.